As founder of a subscription tea company, Oluwaseun has about ten minutes a week for marketing. He does not want more dashboards. He wants to be told the single thing that needs fixing and which numbers he can leave alone.

The briefing skill in the Supermetrics Ads & Marketing Analytics plugin, found in the Claude marketplace, is built around that request. Its listing describes a weekly cross-channel marketing briefing in three parts: the one priority to fix this week, what is working, and what to ignore.

"Cross-channel" here means the briefing spans ads, GA4, Search Console and the store or CRM (customer relationship management system). For Oluwaseun, that brings his paid campaigns, site analytics, search data and shop into one summary. The listing gives "weekly briefing" as a phrase the skill is used for.